A developer on a mobile-banking codebase creates a skill, copies its ID, pastes it into an agent definition, and only then creates the agent. One step out of order breaks the setup.

`ant apply` (`ant` CLI 1.30.0 or later) removes the copying. In its files, resources point at one another by path. Anywhere the Claude API expects another resource's ID, the file gives the relative path to that resource instead. In `agents/reviewer.md`:

```markdown
---
name: Code reviewer
model: claude-opus-5-6
skills:
  - ../skills/pr-summary
---

You review pull requests for correctness, security, and readability.
```

The path `../skills/pr-summary` leads from `agents/` to the skill's directory. When the developer runs `ant apply .`, the command works out the dependency order, creates the skill before the agent that uses it, and substitutes the real ID.